**Can people get around a skills lock by serving skills from an MCP server?**

*I assumed the `"skills"` lock in Claude Code only looked at folders on disk, so a skill delivered over MCP would slip through.*

The lock reaches further than folders. When `"skills"` is in the `strictPluginOnlyCustomization` array in Claude Code managed settings, it also blocks skills from MCP servers that users add, that projects add, and that are passed with the `--mcp-config` flag. One exception applies: skills from claude.ai connectors still load under this lock. The configuration in `managed-settings.json` is:

```json
{
  "strictPluginOnlyCustomization": ["skills"]
}
```